**Help desk reference: three "it didn't migrate" tickets after a Claude Desktop move to Claude Enterprise**

These reports follow a migration of Claude Desktop from a cloud provider to Claude Enterprise. Each describes expected behavior.

**"My interactive dashboard isn't on the Artifacts page."**
Live artifacts (interactive pages) are not migrated, and the **Artifacts** page in Claude Enterprise doesn't list them. Point the user to the files on their computer, which are in `~/Claude/` by default.

**"My SSH coding session is missing."**
A Code session on an SSH host migrates only when Claude Code on the local computer trusts the matching folder in the user's home folder. For a host path of `/home/alice/work/repo`, that folder is `~/work/repo`. Ask two follow-up questions, because some sessions never migrate even with trust in place:

- Is the computer a Mac, with the host folder under `/home`?
- Did the user continue an earlier host conversation with `/resume` in that session, or fork it from one where they did?

A yes to either means the session stays in the old app's data and on the host. A session that does migrate becomes a local session and is no longer on the host.

**"One of my desktop extensions disappeared."**
Check whether it was installed from the extension directory, or whether its `manifest.json` has `"type": "uv"` under `server`. The migration skips both kinds. The user can add them again in **Settings > Desktop app > Extensions** when the organization's extension policy allows it, and needs the `.mcpb` file for an extension that came from one.